**Q: I figured `max_tokens` only limits the visible answer, so I size it to the reply I expect. Does thinking get its own separate allowance?**

It does not. With extended thinking, where Claude reasons in thinking blocks before its final answer, the thinking tokens count toward `max_tokens`. A request should therefore leave headroom beyond the length of the answer you expect.

As a reference point, the Claude Cookbook extended thinking examples on Claude Sonnet 5.5 (`claude-sonnet-5-5`) set `max_tokens=16000`. These are the Anthropic Python SDK arguments they pass:

```python
model="claude-sonnet-5-5",
max_tokens=16000,
thinking={"type": "adaptive", "display": "summarized"},
output_config={"effort": "xhigh"},
```

On Claude Sonnet 5.5, thinking is adaptive, so the model decides how much to think on each request, and adaptive thinking applies by default even when the `thinking` parameter is omitted.